`requestOptions` is the argument through which a single Anthropic PHP SDK call can carry an OpenTelemetry conversation ID. Inside it, the `openTelemetry` key holds an array, and `conversationId` in that array is the ID. Because the value is part of the request options, it is set for that one call. The example below sends a message to `claude-opus-5-6` with the conversation ID `conv_42`.

```php
$message = $client->messages->create(
    maxTokens: 1024,
    messages: [['role' => 'user', 'content' => 'Hello, Claude']],
    model: 'claude-opus-5-6',
    requestOptions: ['openTelemetry' => ['conversationId' => 'conv_42']],
);
```